**An undo button for rule edits**

An internal console at a language tutoring service stores each network rule's JSON before an edit, so that an administrator can undo the change. What should the undo request contain?

These rules are Claude Tag domain entries, handled by the Claude Tag API (beta, Claude Enterprise organizations only). A response holds more than an update takes. Only `match` and `action` go back, while `type`, `id`, `bundle_id`, `read_only`, `created_at` and `updated_at` stay out of the body. `match.condition` must be removed too, because the API can't set it. In Python, with `saved` as the stored JSON:

```python
body = {
    "match": {k: v for k, v in saved["match"].items() if k != "condition"},
    "action": saved["action"],
}
```

The body goes to `POST /domains/{domain_id}`. The condition field is `Match.Condition` in C# and Go and `request_match.condition` in Rust.